**Q: I heard the inbox-manager docs include a full sample digest showing mail routed to other skills. Is that so, and which skills?**

Yes. The digest format reference for the inbox-manager skill, in Anthropic's Small Business plugin, has a made-up worked example for a company called Okonkwo Mechanical. Its "Handed off" section shows three items going to two skills. An invoice and a statement go to ap-processor, and a web inquiry goes to speed-to-lead:

```
HANDED OFF — 3
   Ferguson invoice #88214, USD 1,847 → ap-processor — staged with your other
      bills; say "process my bills" to review
   Sid Harvey statement, USD 612 → ap-processor — same payment run as above
   Web inquiry, Alamo Heights homeowner, 11:40pm → speed-to-lead — first
      reply drafted there, waiting on your approval
```